A catering company's HR bot has a half-built command for telling chefs to retake a Claude course that they did under their own account, plus a cache that assumes course records last forever. Both ideas need revisiting.

A member can move a Claude Academy enrollment from a personal account to your organization. After the move it counts toward the organization, so the Admin API call `GET /v1/organizations/academy/enrollments` lists it, and the move is among the events that set `updated_at`. The bot can suggest moving the course instead of repeating it.

Records can also vanish. An enrollment is deleted when the member deletes their Claude Academy data or their Claude account. To stay accurate, the cache can compare its stored `id` values with a full listing from time to time and drop the ones that no longer appear.